**`INetworkConnectionHandler`**

`INetworkConnectionHandler` is the Zoom Windows Meeting SDK interface that an app subclasses for proxy detection. The Zoom plugin's authentication guide, in Anthropic's knowledge-work-plugins repository, includes `network_connection_handler_interface.h` and overrides three callbacks. Once `onProxyDetectComplete()` fires, the guide considers it safe to proceed with authentication, so the example sets the flag `g_proxyDetected` there.

```cpp
#include <network_connection_handler_interface.h>

class MyNetworkHandler : public INetworkConnectionHandler {
public:
    void onProxyDetectComplete() override {
        std::cout << "[NETWORK] Proxy detection complete" << std::endl;
        // NOW safe to proceed with authentication
        g_proxyDetected = true;
    }
    
    void onProxySettingNotification(IProxySettingHandler* handler) override {
        // Handle proxy settings if needed
        std::cout << "[NETWORK] Proxy settings notification" << std::endl;
    }
    
    void onSSLCertVerifyNotification(ISSLCertVerificationHandler* handler) override {
        // Handle SSL cert verification if needed
        std::cout << "[NETWORK] SSL cert verification" << std::endl;
    }
};
```